Setting up a new laptop, a high-school computing teacher installs Claude Code and tries to make a session reachable from his phone. Running `claude remote-control` prints:

```text
You must be logged in to use Remote Control. Remote Control is only available with claude.ai subscriptions.
```

He hasn't signed in yet. This belongs to the "Remote Control requires a claude.ai subscription" family of errors, which appear when you aren't signed in with a claude.ai account or when another credential takes precedence over your login. Signed out, the `/remote-control` command words it as `Remote Control requires a claude.ai subscription.` or `/remote-control requires a claude.ai subscription.` The fix is to run this in the shell:

```bash
claude auth login
```

Remote Control is available on Pro, Max, Ultra, Team, and Enterprise plans and doesn't support API keys. If the message names another credential, remove it and restart Claude Code.